Metrics are the only signal Sunita wants to point at a dedicated collector, so she sets `OTEL_EXPORTER_OTLP_METRICS_ENDPOINT` to `https://otel-collector.example.com:4318` in a Claude apps gateway managed policy. The metrics keep arriving through the gateway relay.

Claude Code takes a per-signal variable exactly as written and appends nothing, so her value needed the whole path: `https://otel-collector.example.com:4318/v1/metrics`. For direct export, the URL has to pass these checks, or that signal stays on the relay:

* It uses `https://`, or `http://` when the address is loopback.
* It resolves to a path that ends in `/v1/<signal>` and has no query or fragment.
* Its host isn't the gateway's own. An endpoint addressed to the gateway keeps the relay path and its session token.

Direct export also requires Claude Code v2.1.265 or later on the developer's machine.